Claude Code is the tool teams use to cluster failures during hillclimbing, the iterative refinement of an agent against its evals, as Anthropic's forward deployed engineers describe it. It parses large numbers of agent trajectories and feedback from subject matter experts and reports clusters of failure modes, such as stopping before verifying the output or choosing the wrong tool. The engineers typically fix the most common mode first rather than the most recent case. They say clustering before patching keeps the agent tuned to the end-to-end workflow instead of individual cases.